The legal question briefing workflow in Claude Cowork combines the Legal plugin's `/brief` skill, a scheduled morning brief, cited briefs on individual questions, and connectors to messaging and task-tracking tools. Cowork itself is not required to follow it. A user who doesn't see Cowork can start a new conversation in Claude and carry out the same steps there.